**Q: Can any Claude model pick up reasoning from any other? It's all the same API, so I'd guess thinking blocks are interchangeable.**

They aren't interchangeable. The Claude API applies a model check to each replayed `thinking` block, using the producing model recorded in the block's `signature`. A block is readable by the model that wrote it, or by one of a fixed set of other models, and by nothing outside that set.

Compatibility can run one way. Claude Fable 5.1 reads thinking from Claude Opus 5 and Claude Fable 5, among other earlier models, but those two cannot read blocks from Claude Fable 5.1. As of 2026-09-03, an unreadable block is left out of that call and the request still succeeds.